Lars runs the build tooling for a game studio. He wants Claude's pull request reviews to pay extra attention to security while keeping all of its standard instructions. Two similarly named flags seem to fit, and he is unsure which one adds to the instructions and which one discards them.

Both flags are passed through `claude_args` in Claude Code Action, the GitHub action that runs Claude on pull requests and issues. `--append-system-prompt` appends text to the default system prompt, the standing instructions Claude works under. This matches how the `custom_instructions` input behaved in v0; that input is deprecated in v1.0. By contrast, `--system-prompt` replaces the default system prompt entirely.

Because Lars wants to keep the defaults, he appends:

```yaml
claude_args: |
  --append-system-prompt "Focus on security"
```

Choosing `--system-prompt` would have left only his own text in place of the default.